# Worked example: reading a "found" Purview label record

This excerpt, with illustrative values and other fields omitted, shows a `claude_file_text_extracted` activity from the Claude Compliance API feed (`GET /v1/compliance/activities`). It reports Microsoft Purview sensitivity labels read from a file a user added.

```json
{
  "type": "claude_file_text_extracted",
  "purview_sensitivity_labels": {
    "type": "found",
    "labels": [
      {
        "label_id": "3f2a9c10-7b4e-4d21-9a55-0c1e8f6b2d44",
        "entra_tenant_id": null,
        "has_protection": true,
        "set_at": "2025-03-04T09:15:00Z"
      }
    ]
  }
}
```

`label_id` is the label's ID in Microsoft Purview, a lowercase GUID. The null `entra_tenant_id` tells you the file either doesn't name exactly one Microsoft Entra tenant for the label or names something that isn't a GUID. `has_protection` is true, so the file says the label encrypts it. `set_at` is the time the file gives for applying the label, in UTC and whole seconds.

No `label_name` appears, because the Activity Feed doesn't return it. That field, limited to 256 characters, is returned only in file metadata and on the files of chat messages, and it can differ from the display name in Microsoft Purview. Use `label_id` to look up the display name.

One entry doesn't mean one label. Others may exist if part of the file couldn't be read, if an ID in it isn't a GUID, or if the file names more than the 16 the array can hold. Entries come in no particular order, and no two repeat the same `label_id` and `entra_tenant_id`. Had `labels` been empty, every place this file type can store a label would have been read, with nothing found apart from labels marked disabled or removed.

All of these values originate in unsigned text within the file, which makes them grounds for an alert and not proof of classification. A file with no such record may still be labeled, since some files' labels are not read.